The Activity Feed of the Compliance API is served at the following endpoint:

```
GET /v1/compliance/activities
```

It became available on Claude Platform on AWS on June 9, 2026. Access on that platform is governed by IAM, where `ListComplianceActivities` is the action that authorizes requests to the Activity Feed.